An export file that is already downloaded can be imported into Claude Desktop on third-party (3P) without any of the import hosts being reachable. Hosts such as `storage.googleapis.com` and `claude.ai` come into play for import only in the import wizard, during the time that a user is signing in to claude.ai and fetching an export. This applies to the feature named Import from claude.ai, which `claudeAiImport` enables.